**MCP tunnels in Claude Managed Agents: open beta or gated?**

Gated. MCP tunnels are one of two features, along with dreaming, that are in a more limited research preview inside the Claude Managed Agents beta. To enable either, request access with this form:

https://claude.com/form/claude-managed-agents

The broader beta works differently. An organization without HIPAA readiness enabled can use Managed Agents with cloud sandboxes or self-hosted sandboxes without applying to join. It needs credentials for the Claude API or for a cloud platform that offers Managed Agents, plus a beta header on each request to a Managed Agents endpoint. The access request is the extra step that MCP tunnels and dreaming add on top of that.